**A renamed chat may not reappear in polling**

Renaming a chat is not guaranteed to bring it back in an incremental poll of Claude chat metadata, and the same caveat covers other edits of that kind. Three changes do make a chat reappear: a new message, a move into or out of a project, and deletion in claude.ai. This behavior belongs to polling the Claude API compliance endpoint `GET /v1/compliance/apps/chats` with `order_by=updated_at`, a sort key available only when `user_ids[]` is omitted.